**I set `-workspace-claim-size`, yet `cma-dispatcher` preflight still warns that a suspend discards `/workspace`. Shouldn't the claim override my template's emptyDir?**

It doesn't. On the direct path (`-claim-mode direct`, where `cma-dispatcher` creates each CMA session's Sandbox from the SandboxTemplate), a template that defines its own `workspace` volume keeps it. Preflight passes that volume when a persistentVolumeClaim backs it. Any other source, an emptyDir for instance, draws a warning that a suspend discards `/workspace`, and the warning stands even with a workspace claim size configured.

To clear it, back the template's `workspace` volume with a persistentVolumeClaim, or remove the volume from the template so that the dispatcher's own `workspace` claim applies.